What a person types in a Zoom slash command reaches the bot's server in `payload.cmd`, delivered by a `bot_notification` webhook event. From there the app handles the command and answers by calling `sendChatbotMessage()`. The `build-zoom-team-chat-app` skill in the partner-built Zoom plugin calls this sequence, from typed `/command` to sent response, the chatbot lifecycle of a Chatbot API app.

```javascript
const { toJid, cmd, accountId } = payload;

await sendChatbotMessage(toJid, accountId, {
  body: [{ type: 'message', text: llmResponse }]
});
```

In this excerpt from the skill's LLM example, `llmResponse` is the text produced by processing `cmd`.